**Q: How did Reversia pick its model provider? Any real evaluation?**

There was one. When Reversia, a translation platform for Shopify stores, decided to rebuild its translation layer on a large language model (LLM), the team ran a structured benchmark across multiple providers. Each model was tested side by side on real merchant content, across multiple language pairs.

Reversia's criteria were translation quality, contextual understanding, tone consistency, and the ability to handle glossary rules and HTML structure. Glossary rules are the merchant-defined instructions that Reversia applies during translation. According to Anthropic's case study, Claude scored highest on all four quality metrics in Reversia's benchmark. At the time of the case study, the company ran Claude Sonnet 4.6 as its primary translation model.